**Q: How many complaints does it take before something lands on the pulse's Watch List?**

One. The Watch List section of the business-pulse skill, part of Anthropic's Small Business plugin, has no numeric thresholds at all. Any escalation or complaint that appears in mail or Slack gets surfaced. The skill's thresholds file treats severity as contextual, so its instruction is to "surface and let the owner decide." An annoyed one-line email and a serious escalation in a Slack channel would both be shown, and judging how much each one matters is left to the business owner.